`not read: symlink to a likely secret` appears in Claude Code after you `@` mention a symlink (a symbolic link to another file) whose target looks like a secret. The target file wasn't read. If you do want Claude to read it, add a `Read` allow rule, a permission rule that allows reading, for the file that the symlink points to. After that, mention the symlink again.